**I'm in Toronto and a coworker told me Claude only works in the US. True?**

Your coworker is mistaken. Canada is one of the locations where Claude can be accessed, so Toronto is covered. Across North America, Claude is available in three countries: the United States, Canada and Mexico. That means a team with people in Toronto, Chicago and Mexico City has everyone inside a supported location. All three countries appear by name among the supported locations in the Claude Help Center article "Where can I access Claude?", which is the place to check any other country your colleagues work from.